**Q: A colleague's code rounds the image height up to the next multiple of 28 before using it as the divisor for Claude's y coordinates, "to account for padding." Keep it?**

Remove it. Claude does pad every image up to a multiple of 28 pixels, but the padding goes on the bottom and right. The origin stays at the top left, so the positions Claude returns are not offset.

Conversion code should never divide by the padded size. Take an image that Claude processes at 1456x819: padded, the height is 840, yet the right divisor is 819. A y of 273 maps onto a 1080 px original as 273 * 1080 / 819 = 360, whereas dividing by 840 gives 351. Don't add the padding to your images yourself either, since Claude does that step.